**Getting the same failure signal whichever model you call**

Invalid thinking can slip past silently on the Claude API: when a request has no beta header, the model might accept blocks whose preceding content was changed and return no error. A clean test without the header is therefore worthless as evidence. To make each prefix check failure surface as a 400 error on every model, do two things on every request. Send `anthropic-beta: thinking-binding-controls-2026-08-01`, and set `thinking.block_binding.prefix_mismatch_behavior` to `"error"`. This matters for apps on models with preserved thinking, such as `claude-sonnet-5-6` or `claude-haiku-5-5`.